An insurance comparison site has routed tickets for years with a trained text classifier, exposed as `route(subject, body)` and returning one label. A developer moving to Claude Haiku 5.5 (`claude-haiku-5-5`) copies Anthropic's Python example and starts editing every caller to pass one string and unpack two values.

That work runs in the wrong direction. The example's `classify_support_request(ticket_contents)`, which wraps the Claude API call and returns a summary and an intent (the category label), is the shape for a fresh build. Where an automation based on traditional machine learning already exists, Anthropic advises following its signature instead. The developer keeps the old name, arguments and return value, and puts the Claude call behind them:

```python
def route(subject, body):
    summary, intent = classify_support_request(f"{subject}\n{body}")
    return intent
```

The callers stay as they are, and the label now comes from Claude.